**Briefing: Kepler and Kepler Finance**

Kepler is a startup that built a trust and verification layer for AI in financial services. It was founded in 2025 by Vinoo Ganesh, its CEO, and John McRaven, its CTO. The layer is deterministic infrastructure, and the company's stack is AWS, Rust, Python and containers for orchestration. Anthropic profiled the company on April 30, 2026 in its series "How startups build with Claude."

*Product.* Kepler Finance is a research platform for financial services. Analysts type questions in plain English and get back answers that they can verify instantly. Two parts power it: Kepler's deterministic infrastructure, and Claude as the layer that reasons and interprets.

*Coverage.* Anthropic's profile reports that in less than three months Kepler indexed:

- 26M+ SEC filings
- 50M+ public documents
- 1M+ private documents
- 14,000+ companies across 27 global markets

Besides filings, the platform's data takes in earnings call transcripts, IR presentations, consensus estimates and private data.

*Origins.* Ganesh and McRaven spent years at Palantir, where they built data systems for defense, energy and financial firms. Before starting Kepler they talked with 147 financial firms, among them private equity firms, hedge funds and investment banks. Nearly all gave the same message: everyone wanted to use AI for research, but nobody trusted the output. One managing director put it as a question: "How am I supposed to trust something I can't audit?"